**Worked example: adding oversight to a Go tool application**

Priya maintains a Go program that calls the Claude API through the SDK's beta tool runner, which handles the tool use loop for her. One tool deletes old build files. Its input schema is generated automatically from the `jsonschema` tags on a struct:

```go
type DeleteInput struct {
    Path string `json:"path" jsonschema:"required,description=The file to delete"`
}
```

Her team asks for two changes: a person approves each deletion, and the program validates messages as they arrive.

She first considers a manual loop. In the Go SDK, that is the fit when a tool call needs a person's approval first, or for custom logging or conditional execution, while the runner is recommended otherwise. Moving would mean redefining the tool with `ToolParam`, whose input schema uses a map in place of struct tags. She would also check `StopReason`, execute the tool herself, and feed `tool_result` blocks back to the model.

Since her code already uses the runner, a smaller change is available. She gates the approval inside the delete tool's handler, the function that receives `DeleteInput`. If the person refuses, the handler denies the call there.

For validation, she stops calling `RunToCompletion()` and steps the runner with `NextMessage()`, reading each message as it comes. Iterating with `All()` would serve the same purpose. When a check shows that the next request should differ, she adjusts it through the runner's public `Params` field.